Late one evening, the maintainer of a podcast show-notes generator notices that a resumed answer from `claude-sonnet-5-6` looks wrong in a way that none of the known fixes explain. The app calls the Claude API with Resumable Messages, a beta feature (beta header `resumption-2026-10-08`) that continues an unfinished turn from a resumption token. Her plan is to paste screenshots into a forum thread.

The way to report an unexpected response under Resumable Messages is to send that response's request ID to support.

Some symptoms have a direct fix and are worth ruling out first. Output that appears twice is handled by skipping, in the display, deltas marked `replayed: true` whose output was already shown, while still building the block from every delta. A resuming request that fails with a 429 error, a 5xx error, or a stream `error` event is sent again with the same token, and each served retry is billed.